**Timeline: Web Search and Web Fetch on the Anthropic API**

**May 7, 2025: web search launches.** Anthropic announced web search on the Anthropic API, a new tool that gave Claude access to current information from across the web. The stated purpose was to let developers build applications and agents on Claude that deliver up-to-date insights. Several other details were announced that day:

- *Models.* The tool was available for three models: Claude 3.7 Sonnet, the upgraded Claude 3.5 Sonnet, and Claude 3.5 Haiku.
- *Price.* Searches cost $10 per 1,000, and standard token costs applied on top of that.
- *Claude Code.* Web search also became available in Claude Code, adding the latest information from the web to development workflows. With it enabled, Claude Code could access current API documentation, technical articles, and other information on development tools and libraries. Anthropic named three situations where this was particularly valuable: working with new or rapidly evolving frameworks, troubleshooting obscure errors, and implementing features that require version-specific API references.
- *Poe.* Anthropic said Quora was bringing web search to Poe, its AI platform. Spencer Chan, Head of Poe Product at Quora, said the tool was cost effective and delivered search results with impressive speed, and that this would benefit people who need real-time information while using Claude models on Poe.

**September 10, 2025: web fetch is added.** Anthropic updated the same announcement to report a second tool. Developers could now add the web fetch tool to their API requests, and Claude would fetch and analyze content from any webpage URL.